**When I run `/cwc-fix` in Agent Battle, does Claude just restart everything and hope for the best?**

No. The `cwc-fix` command in anthropics/cwc-workshops has Claude run every part of a health check first and then reason from the results. Five areas are covered. The first is the list of running processes:

```bash
ps -eo pid,comm,args | grep -E 'java.*server.jar|node.*bot.js|node.*server.mjs|cloudflared' | grep -v grep
```

After that come the local bot state at `http://localhost:8088/state`, the bot's relay registration, the event server's leaderboard endpoint, and recent errors from three logs: `/tmp/mc-server.log`, `/tmp/mc-bot.log` and `/tmp/event-local.log`.